**Q: A colleague told me that with Paytm Payment Gateway on the Claude marketplace, I'd still have to write API calls to pull refund or settlement data. Is that how it works?**

Not according to its listing on the Claude marketplace, which says "No dashboard switching, no API calls." The work is described as happening through conversation with Claude once a Paytm merchant account is connected. The listing names five things a user can do that way: look up transactions, search payment links, track refunds, review settlement status and reconcile payments. Refund tracking and settlement status, the two areas you mention, are both on that list, so by the listing's account you would ask Claude about them in conversation.